**Where do I configure screen width and height for `computer_toolset_20260801`?**

*I can't find the fields, and I figured the API needs them to fit my big monitor's screenshots.*

There are no such fields. The computer use toolset takes no display dimensions, and you declare it with a single entry in `tools`:

```json
{"type": "computer_toolset_20260801"}
```

The Claude API also doesn't downscale anything on your behalf. Screenshots and zoom images must already fit the model's image size limits when you return them, and an oversized image in a `tool_result` is rejected with a validation error.

For a screen larger than the limit, your application code does two things and nothing more: it resizes each screenshot before returning it, and it scales the coordinates Claude returns back to the original screen space.